To block outbound traffic from a Claude Managed Agents container by default and open only chosen destinations, set the environment's network policy to `limited`. Access is then granted through `allowed_hosts`, `allow_package_managers` or `allow_mcp_servers`. When the container should instead reach the network freely, the other policy, `unrestricted`, is the fit. It allows full egress, although a general safety blocklist still applies to it.